**I worked through a protocol with Claude a while ago and I'd love not to scroll through my old conversations to find it. Can Claude look back through them for me?**

It can if you are on a paid plan. On paid plans, Claude can search your past chats. That ability comes in addition to Claude's memory, which is the set of notes Claude takes on what you tell it and brings into later chats when memory is turned on. Memory is on by default on personal plans, while searching past chats is a paid-plan capability, so check which plan you have before counting on it to find the protocol discussion.